**A call in the response, but no output after it**

While debugging an async tools loop on the Claude Messages API, you may notice a server tool call or MCP connector call with nothing answering it. The call is pending, and the API executes it once the application sends the next request. You can confirm the state by comparing identifiers: take the `id` of the `server_tool_use` or `mcp_tool_use` block and look for an equal `tool_use_id` among the blocks that follow it in that response. Finding none means the result doesn't exist yet.